**Q: Do raw responses in the `anthropic` Python SDK still make me dig through `http_response` to iterate over lines of the body?**

Not in 1.x. The object returned by `.with_raw_response` now exposes the iterators `r.iter_bytes()`, `r.iter_text()` and `r.iter_lines()` directly, along with `r.json()`. On an async client, the JSON call is `await r.json()` and the iterators are consumed with `async for`:

```python
r = await client.messages.with_raw_response.create(...)
async for chunk in r.iter_bytes():
    ...
```

In 0.x these were reachable only through `r.http_response`, as in `r.http_response.json()` or `r.http_response.iter_bytes()`. Those forms keep working in 1.x, so existing lines can be left in place during an upgrade.